Exactly one organization's log is read by each call to the Access Transparency transparency log (beta), so the Compliance API has to know which one is meant. With an organization-level Compliance Access Key the answer is implied, and any organization you do name must be the key's own. With a parent-level key, which can reach the log of each enrolled child, you identify the child on every request, and leaving it out yields `400`. The identifier, an `org_...` tagged ID or the organization UUID, goes in the `organization_id` query parameter.